For a florist's delivery scheduler, a developer copied the fixed function-calling overhead for Claude Opus 5 into a budget and reused it for Claude Sonnet 5 and Claude Haiku 5.5. One of those rows is too low.

The overhead is the special system prompt that the Claude API includes automatically when `tools` are used. Its size depends on the model and on the `tool_choice` setting:

| Model | `auto` or `none` | `any` or `tool` |
| :---- | :---- | :---- |
| Claude Opus 5 | 286 tokens | 406 tokens |
| Claude Haiku 5.5 | 286 tokens | 406 tokens |
| Claude Sonnet 5 | 354 tokens | 474 tokens |

The Claude Haiku 5.5 row was right, while Claude Sonnet 5 needs 68 more tokens in either column. These counts assume at least one tool and are added to the request's normal input and output tokens.